**No way back to the earlier Claude in Slack**

Suppose an admin has moved a Slack channel to Claude Tag and wants the old behavior again, where `@Claude` answered through each user's own linked claude.ai account. That reversal isn't available for a channel or for a workspace. The earlier Claude in Slack is retired, and its entry in the **Claude Tag version** setting, **Legacy (disabled)**, is not a value that a workspace or channel can be switched to. One-to-one direct messages still run on each user's own claude.ai account.